Zoom GraphQL is not a replacement for webhooks, according to the GraphQL guidance in the partner-built Zoom plugin for Claude. The plugin's `graphql-queries.md` example, in the `rest-api` skill of the anthropics/knowledge-work-plugins repository, puts the pitfall this way: "Assuming GraphQL replaces webhooks. It does not." The file describes GraphQL as an alternative query surface and records this assumption among the mistakes seen in forum threads.